A ticket on a running-coach app's board reads: "Add memory for the coaching agent, and find out what opt-in value to put in our config." The engineer who picks it up uses the Anthropic SDK and expects to add a new constant and thread it through the code.

No constant is required. The ticket calls for Memory Stores, part of the Claude Managed Agents beta, and memory store calls live under `client.beta.memory_stores.*`. The SDK automatically sets the beta header `agent-memory-2026-07-22` on every call in that namespace, so the engineer makes those calls without passing any beta value.

She should also check that nothing in the app adds `managed-agents-2026-04-01` to these calls. On memory store endpoints `agent-memory-2026-07-22` replaces it, and sending both on one memory store request returns a 400. Attaching a store to a session is a session call, where the SDK sets `managed-agents-2026-04-01`.